**Layout rules for `files[]` in Create Skill**

The `files[]` parameter of the Claude API's beta Create Skill endpoint (`POST /v1/skills`) places two requirements on what is uploaded. First, all of the files must be in the same top-level directory. Second, the upload must include a `SKILL.md` file, and that file must sit at the root of that directory. An upload spread over two top-level directories does not meet the first rule, and one without `SKILL.md` does not meet the second.